For a recipe-sharing site's nightly moderation run, the developer wants to open with a system-level instruction. She remembers that the opening events of a directly created session have no place for one, so she has been pasting the instruction into the user text. She also wonders whether that instruction could be the only opening event.

Scheduled deployments in Claude Managed Agents (beta, header `managed-agents-2026-04-01`) differ from sessions here. A deployment runs an agent on a cron schedule, and its `initial_events`, the events that kick off each run, accept `system.message`. A session's `initial_events` do not accept that type.

A `system.message` cannot stand alone, though. The list must still contain at least one starting event, which is a `user.message` or a `user.define_outcome`. Her instruction can move into a `system.message`, with the request to review the day's posts kept beside it as the starting event.